No network calls, nothing stored, and all processing done locally in the server process: these are the data-handling statements made by the listing of a Claude marketplace plugin that pseudonymises patient identifiers and personally identifiable information (PII). Its tagline puts the point as "on-device, nothing leaves your machine." The plugin described in these terms is Redacta.